**How a test finds a mod's button or field**

A test for a Claude Code mod has to name the control that it presses or types into, and it does so by the control's key. For a `Button` with a `label`, or with just one string as its child, that text becomes the key automatically when none is given. Text fields and dropdowns get no such fallback, so each `Input` and each `Select` needs an explicit `key` prop.

```javascript
Button({ children: ['Add one'], onPress: addOne }) // found as 'Add one'
Select({ key: 'size', options: [{ value: 'sm', label: 'Small' }], onSelect: pickSize })
```